**What a self-hosted sandbox puts in your hands in Claude Managed Agents**

In Claude Managed Agents (beta), a team that uses a self-hosted sandbox has its own infrastructure returning tool results to the session. That arrangement affects both how the team reads a waiting tool call and who looks after some of the data.

Consider the waiting call first. An `agent.tool_use` event in a self-hosted sandbox can be pending because your sandbox has yet to send back the tool's result. When such an event sits unanswered, the sandbox is one place to look. Session status is also an incomplete guide to pending work. If workflow runs are open, or if the session has async tools, a tool call can wait for your answer while the session continues to show `running`. The rule in those two cases is to answer each call when its event arrives.

Data is the second matter. Copies of tool inputs and outputs that sit on your own infrastructure are yours to retain or delete. The session itself is a stateful resource, and its transcript persists until you delete it.

Self-hosting also appears in the retention terms. Managed Agents is not currently eligible for Zero Data Retention (ZDR), with one exception: self-hosted Managed Agents under Legacy ZDR. The exception names both conditions, self-hosting and Legacy ZDR. Managed Agents is also not currently eligible for HIPAA Business Associate Agreement (BAA) coverage.